`cache_control` is a setter available at two levels for Claude API prompt caching in the beta Rust SDK. Called on a block such as a `TextBlockParam`, it marks that particular block. Called on the request's `MessageCreateParams`, it caches up to the last cacheable block. Both accept `CacheControl::ephemeral()`.

```rust
use anthropic::types::messages::{CacheControl, TextBlockParam};

// on one block
let system = TextBlockParam::new(long_system_prompt).cache_control(CacheControl::ephemeral());

// on the whole request
let params = params.cache_control(CacheControl::ephemeral());
```